**Claude Code keeps prompting me whenever Claude loads the same MCP skill. Can I approve it once? And how would I take that back later?**

In the terminal, pick **Allow this version** on the skill's prompt if that option is shown. From then on, Claude Code skips both the prompt and the auto mode classifier for that skill, until the skill's files change. To withdraw the approval, run `/permissions` and delete its rule.

There are exceptions. With an ask rule or the **Restrict to Always ask** option, Claude still needs your approval on every load. In plan mode without either, you see the prompt even for allowed versions, although the skill can load without one in terminal sessions with bypass available.